**Sample `okta` issuer for self-hosted Claude Managed Agents**

This `auth.issuers` entry in the settings file names an identity provider `okta`, accepts tokens for `api://cma-server`, and maps groups to roles:

```yaml
auth:
  issuers:
    - name: okta
      issuer_url: https://login.example.com/oauth2/default
      audiences: [api://cma-server]
      roles:
        - group: cma-admins
          role: admin
        - group: "eng-*"
          role: developer
```

Don't reuse these `roles` entries with providers such as Google and GitHub Actions. They sign tokens for all their customers under one issuer URL, which means outsiders can get a token for your audience.